**Do artifacts and tool-generated files outlive the chat that produced them?**

*I assumed they were stored on their own, but the Compliance API now says:*

```text
Artifact version not found: 'claude_artifact_version_01KmNpQrSt3UvWxYz5AbCdEfG'
```

Usually they do not. Generated files (`claude_gen_file_...`) and artifacts are normally deleted together with the chat they were created in, and that includes the case where a user deletes the chat in claude.ai. Some exceptions exist where content remains after a delete.

The 404 `not_found_error` itself means that the ID in the path matches no tool-generated file or artifact version readable through the Compliance API. To learn why, look up the originating chat with Get chat messages and check whether its `deleted_at` is populated.